**Q: I see a skill called tres-recon-gaps in the TRES Finance plugin. What is it for, and what do I get out of it?**

The tres-recon-gaps skill handles reconciliation gap resolution. It is one of the skills in the TRES Finance plugin for Claude Code, a plugin for blockchain accounting workflows, ledger management and transaction analysis that is listed in the GitHub repository anthropics/claude-plugins-community. Its output is a standalone HTML dashboard titled "Reconciliation Gaps". The dashboard groups gaps by asset and lists each one in a table row with its wallet, platform, fiat gap, token gap, on-chain balance and calculated balance. Buttons on each row copy a prompt that you paste into the Claude chat to resolve that gap.